chattermill-best-practices is a skill included in the Chattermill plugin, which the Claude marketplace lists for connecting an AI agent to Chattermill customer feedback. The skill covers three topics: discovery, filters, and deep links back into the Chattermill app. It ships in the plugin alongside the Chattermill MCP server, which users sign in to with their Chattermill account.